# How to Get the K-12 Teacher Skills Running

The agent skills in the GitHub repository anthropics/k12-teacher-skills can be used in two ways. The steps below cover both.

**Step 1: Check whether an install is needed.** Anyone with a Claude for Teachers account can stop here. The skills are already installed on those accounts, and no extra install is required. In any other place, the plugin or the skills have to be loaded manually.

**Step 2: Load the plugin by hand.** Claude Code is one example of a place that needs a manual load. Three commands, run in this order, do the job:

```
git clone https://github.com/anthropics/k12-teacher-skills
claude plugin marketplace add ./k12-teacher-skills
claude plugin install k12-education@k12-teacher-skills
```

The first line copies the repository to the local machine. The second adds the cloned folder as a plugin marketplace. The third installs the plugin, which is called `k12-education`, from the marketplace `k12-teacher-skills`. The plugin name differs from the repository name, so the last line is worth typing carefully.

**Step 3: Check for the standards connector.** The skills are written to make effective use of the Learning Commons Knowledge Graph, a Claude connector that gives Claude access to academic standards across all 50 states and the progressions beneath those standards. Every teacher using Claude for Teachers has this connector included. For an environment that does not have access to these tools, the repository's README advises adapting the skills.